"Conditional Question Flow" is Pattern 3 in the interactive-commands reference of the command-development skill (plugin-dev plugin). A Claude Code slash command opens with one AskUserQuestion prompt and branches on the reply. The example asks about deployment complexity:

```markdown
Question: "How complex is your deployment?"
Header: "Complexity"
Options:
  - Simple (Single server, straightforward)
  - Standard (Multiple servers, load balancing)
  - Complex (Microservices, orchestration)
```

"Simple" brings no additional questions and a minimal configuration. "Standard" leads to questions on load balancing strategy and scaling policy. "Complex" leads to questions on orchestration platform, service mesh, monitoring and logging aggregation.